The booking assistant of a climbing gym reserves wall time through a custom tool. Its Go loop runs every tool call it finds in a reply and exits when it finds none. One day it tries to book from a call whose arguments are incomplete.

The loop should look at why the response ended. In the Anthropic Go SDK, `resp.StopReason` holds that reason, and `anthropic.StopReasonToolUse` is the constant to compare against in a manual tool-use loop. Tools run only when the two are equal, because any other stop can cut a tool call off:

```go
if resp.StopReason != anthropic.StopReasonToolUse {
    break
}
// run the requested tools here
```

If the request also includes server-side tools, check for `anthropic.StopReasonPauseTurn` first. It means a server-side tool hit its iteration limit, and re-sending the request continues the turn.